**Must users start over after the model changes?**

No. A thread that has been running on Claude Opus 5.5 or Claude Fable 5.1 can carry on with Claude Fable 5.2 in the Messages API. The risk lies in threads that the application modified along the way, for example by swapping the system prompt, altering the tool definitions or rewriting a past message. Those can be rejected with status 400 once their thinking blocks are sent to the new model. The error to watch for is "The block is bound to a different conversation," raised by the prefix check.